The Financial Datasets plugin for Claude includes six tools for filings, earnings and KPIs (key performance indicators). Their names on the Claude marketplace listing are:

```
get_filings
get_filing_items
get_earnings
get_kpi_guidance
get_kpi_metrics
get_kpi_non_gaap
```

Two of them are named for filings, one for earnings and three for KPIs. The listing's description refers to the corresponding data as primary-source SEC filings, earnings and operating KPIs, where SEC stands for the U.S. Securities and Exchange Commission.